**The two `metadata` keys in the claude-quickstarts Docker sandbox agent: needed?**

Neither one is. The agent file `agents/sandbox-demo.md`, in the Docker self-hosted sandbox demo, carries these two keys in its frontmatter, and its comments mark both as safe to remove:

```yaml
metadata:
  anthropic_quickstart: self-hosted-sandboxes/docker
  anthropic_cookbook: claude-quickstarts/self-hosted-sandboxes
```

They are labels with different purposes. `anthropic_quickstart` names the example within the quickstart, here the Docker one. `anthropic_cookbook` tells Anthropic which quickstart the agent came from. The `tools` entry in the same frontmatter is a different matter: `agent_toolset_20260401` is required, so leave it in place when trimming the file.